The worked example in the outreach-composer skill's output template, from Anthropic's Small Business plugin, uses made-up people and companies to show a four-message sequence over 21 days. Ray writes to Dana Whitfield of Ridgeline Property Group. Message 1 opens on a specific trigger, a permit filed for the Kellogg Street building. Message 2 (day +4) cites a customer result, message 3 (day +11) is a heads-up on a new commercial refrigerant rule that is "useful either way," and message 4 (day +21) is a clean close-out with the door left open.